**Q: I'm new to all this and just joined a university lab as a researcher. Am I right that the person who runs our lab has to qualify for the Claude Team plan for scientists, and then adds people like me?**

Yes, that is how it works. In its Aug 27, 2026 announcement, Anthropic said the person who qualifies must be a principal investigator, or hold an equivalent role, at an academic or nonprofit research institution. That person goes through verification first. After being verified, they can add the researchers in their lab to the plan. Your route to a seat is therefore through your principal investigator, once their verification is complete.